Sometimes only one kind of share matters, such as whether a member-owned Plugin has been shared with everyone in a Claude Enterprise organization. The Claude Plugins API can filter for that on `GET /v1/organizations/plugins/{plugin_id}/shares` (List Plugin Shares). Shares to every member match `organization`, shares to a single RBAC Group match `rbac_group`, and shares to a single member match `organization_member`. The chosen value is sent in the optional query parameter `target_type`.